An interface designer wants an automated check of how a chart looks when the pointer rests over a data point. Pressing a button there would spoil the test, so the pointer has to travel to the spot and do nothing else. In the Claude Messages API, the browser tool `mouse_move` fits the job: it moves the pointer to a viewport coordinate without clicking.

The destination is a coordinate, meaning a point in the browser viewport measured in viewport pixels, the same frame as a full-viewport screenshot. This differs from `middle_click`, which can act on a coordinate or on an element by reference and which does press a button.

To recognize the action in a response, the designer looks for a `BrowserMouseMoveToolUseBlock`. It has `type: "tool_use"`, `name: "mouse_move"` and `toolset_name: "browser"`, and its `input` is typed `BrowserMouseMoveInput`.